Suppose a conversation with Claude Haiku 5.5 starts under one Claude Platform account and its saved content is then used under a second account. Whether the model's earlier thinking remains usable depends on how the two accounts relate. It does if the second account is linked to the first, and otherwise it does not. This restriction to the originating account and its linked accounts applies to Claude Haiku 5.5's thinking blocks.